**Can I delete my refusal branch now that fallbacks are on?**

*Cleaning up. With the beta `fallbacks` parameter set on our Claude Fable 5.2 calls, the `refusal` handler looks like dead code.*

Keep it. A fallback re-runs a request that `claude-fable-5-2` declined on another model, and that model can decline as well. The Claude API then returns a final response with `stop_reason: "refusal"`, which means the whole chain of models refused, the fallback included. Your handler still covers that case, and in a shell script the check looks like this, with the JSON response stored in `$response`:

```bash
if [ "$(echo "$response" | jq -r '.stop_reason')" = "refusal" ]; then
  echo "every model in the chain refused"
fi
```